**An image that implies a claim**

A competitor's logo crossed out with a red X implies a claim without using any text. Anthropic's claude-for-legal repository instructs Claude to flag an image like that during a review of marketing copy, while leaving the visual review itself to human judgment. Design and imagery otherwise fall outside the scope, which is "words only". This boundary is set by marketing-claims-review, a skill in the product-legal plugin.